Marcus keeps everything on his Desktop: tax PDFs, holiday photos, and the six spreadsheets for the school fundraiser he wants summarized. Selecting the Desktop in Claude Cowork would be quickest, but it is the wrong move. The folder Claude is pointed at defines what it can read and write, so a catch-all location such as Documents, Downloads or Desktop amounts to letting a new colleague rummage through every file he owns. A dedicated working folder fixes this in three steps. He creates a folder for the job, say "Fundraiser," then moves or copies the six spreadsheets into it, and finally points Claude at that folder. Claude gets what the task needs, and the photos and tax files stay outside its boundary.